**An `SDKUserMessage` that redirects Claude mid-turn (TypeScript Agent SDK)**

The `SDKUserMessage` below is meant to be sent while a turn is running. It sets `priority: "now"`, gives the message a `uuid` from `randomUUID()` in `node:crypto`, and declares `origin: { kind: "human" }`. On Claude Code v2.1.286 or later, that combination asks Claude to change course while a shell command still in progress moves to the background instead of being lost.

```typescript
import { randomUUID } from "node:crypto";

const message: SDKUserMessage = {
  type: "user",
  message: { role: "user", content: "Skip the integration tests and summarize what you have so far" },
  parent_tool_use_id: null,
  uuid: randomUUID(),
  priority: "now",
  origin: { kind: "human" },
};
```